Hana writes firmware by day and uses her claude.ai account for a cooking newsletter on weekends. When she opens Claude Code in her terminal, the plugins and skills she enabled on claude.ai come along, and she would like her coding sessions to go without them.

Two Claude Code settings handle this for terminal sessions. `syncClaudeAiPlugins` can stop loading the plugins enabled on her claude.ai account and stop downloading new ones. `syncClaudeAiSkills` can stop downloading the skills enabled on that account.

Both keys are accepted in user settings (`~/.claude/settings.json`), local settings (`.claude/settings.local.json`) or managed settings deployed by an organization. The project file `.claude/settings.json` is outside their scope, so Hana shouldn't put them there. Since the preference is hers personally, the user file is the natural place.